**Does pinning `high` reproduce Claude Sonnet 5.5 behavior?**

Not necessarily. One level name can produce different amounts of thinking on Claude Sonnet 5.5 and Claude Sonnet 5.6, so the sound approach is to run your own workload at several levels and compare the results. Pinning is still required if you want `high` at all, because a request that leaves the choice open gets `medium` on Claude Sonnet 5.6, whereas it got `high` on Claude Sonnet 5.5. The setting in question is the effort level.